**Credential resolution in the knowledge-wiki notebook**

The notebook of the knowledge-wiki quickstart (anthropics/claude-quickstarts) creates its client with no credential arguments:

```python
Anthropic()
```

As a result, the client walks the standard credential chain and takes the first entry it finds. The order is:

1. `ANTHROPIC_API_KEY`
2. `ANTHROPIC_AUTH_TOKEN`
3. the profile named by `ANTHROPIC_PROFILE`
4. Workload Identity Federation
5. the active `ant auth login` profile

The quickstart's setup file says to pick whichever method the user's organization uses.